**Q: Tools are defined. What goes at the bottom of the Python file to start the MCP server?**

Call `mcp.run(transport="stdio")` from a `main()` function, and invoke `main()` under the usual script guard:

```python
def main():
    # Initialize and run the server
    mcp.run(transport="stdio")


if __name__ == "__main__":
    main()
```

`mcp` is the server object that your tools are registered on with `@mcp.tool(...)`. This starts the Model Context Protocol (MCP) server over the STDIO transport, as in the Python weather server tutorial (Python 3.11 or higher, Python MCP SDK 2.4.0 or higher). A STDIO server must never write to stdout, because that corrupts the JSON-RPC messages and breaks the server. Keep `print()` out of it entirely and use the standard library `logging` module, which writes to stderr.